An IT coordinator at a small architecture firm reviews add-ons before staff install them. A colleague has asked for a plugin that builds slide decks from Claude, and the coordinator wants to record exactly which tools it exposes.

The plugin is Gamma, and its page in the Claude marketplace has a section headed "Tools" that names three:

- `generate`
- `get_themes`
- `get_folders`

That is the whole set shown on the listing, which gives the names without describing their parameters or outputs. The coordinator can copy the three identifiers into the review exactly as written and set them beside what the listing says Gamma does overall: it creates presentations, documents, social media posts and websites from prompts or notes, with customizable themes, directly from Claude.